Rule R3 of the `k12-lesson-differentiation` science reference, in anthropics/k12-teacher-skills, sets three requirements for below-level scaffolds. They must help students access and make sense of their observations, using structured observation prompts or annotated diagrams. They must support the move from observation to a data representation, using a guided data table or a partial model template to populate. They must also support construction of a CER (claim, evidence, reasoning) with a sentence support, without providing the explanation itself.